**Give me a checklist for the first minutes of a Claude session that resumes a multi-window coding task from scratch.**

Spell out three steps, in direct language. First, have Claude establish where it is and limit its file access to that directory. Second, point it at the saved state: `progress.txt` (freeform progress notes), `tests.json` (structured test status), and the git logs. Third, make it manually run a fundamental integration test before it implements any new feature. Being prescriptive about startup is the recommended approach for a fresh context window. As prompt text:

```text
Call pwd; you can only read and write files in this directory.
Review progress.txt, tests.json, and the git logs.
Manually run through a fundamental integration test before moving on to implementing new features.
```